**Q: Planning to have students write an AI reflection after every task, same format each time. Good idea?**

Reflection is worthwhile, but repeating one format is the risk. Claude Academy's Teaching AI Fluency course says in its lesson "Designing assignments for AI Fluency" that reflection-based assignments develop metacognitive awareness, meaning awareness of one's own thinking. It also warns that they need variety to avoid fatigue. Learning journals and personal policy statements are the two examples the lesson gives, so you have more than one form to draw on. Reflection can also be combined with outcome-based or process-based components, so it doesn't have to carry the whole assignment.